Four of five settings stayed under 750 output tokens when Claude Opus 5.5 answered the same monolith-versus-microservices question three times per setting. The ranges were 468–495, 540–569, 450–578 and 655–722, belonging to the effort levels `low`, `medium`, `high` and `xhigh` in that order. The fifth, `max`, produced 3,352–6,835. Effort is the Claude API control over tokens spent per response, and these figures are from Anthropic's example effort sweep. They depend on the prompt and the model, so an app needs its own measurements.